A bakery owner who writes her own website copy finds abstract advice hard to act on. Told that a paragraph clashes with her brand's voice, she would rather see the sentence rewritten. The brand-review skill, in the marketing plugin of Anthropic's knowledge-work-plugins repository, tells Claude to include a part called Revised Sections in its review. For the top 3-5 highest-severity issues, it provides a before/after that shows the original text and a suggested revision. Severity is the skill's High, Medium or Low rating of how serious an issue is. The before/after treatment covers only those top few issues, while every issue found still gets a suggestion in the Detailed Findings table. If she wants more, Claude offers after the review to revise the full content with the suggestions applied.